**Why a vault ID appears in every request for a secret**

Any request that touches an individual secret in Claude Managed Agents (beta) carries a `vault_id` in its path, whether it creates, lists, reads, updates, deletes, archives or validates. All such endpoints begin with `/v1/vaults/{vault_id}/credentials`, because each secret is stored inside a vault, the store that Anthropic manages for the developer. The platform's term for one of these individual secrets is a credential.